When more than one skill in Claude for Financial Advisors needs the same passage of text, the passage is kept in a shared folder and each skill refers to it by path. A `SKILL.md` writes `@${CLAUDE_PLUGIN_ROOT}/partials/<path>`, and the passage is attached at the spot where that reference appears. The folder is `partials/`, and the contributing guide calls these shared passages partials.